When Claude says the word "merged" in a Claude Code desktop session, a short fireworks show can go off over the backdrop theme. This is a feature of Anthropic's Theme examples plugin, which runs one show at a time. A user who does not want the show on "merged" types `/fireworks auto off`, and restores it later with `/fireworks auto on`. That setting leaves the manual command alone, so `/fireworks` continues to launch a show on request.